The agent announced that its report was saved, but a freelance consultant sees nothing new on his laptop and has a client meeting in an hour.

With Claude Managed Agents, the agent works inside a hosted container, so the file has to be fetched. Anything written to `/mnt/session/outputs/` is persisted and exposed through the Files API (beta), scoped to the session; files written elsewhere in the container are not persisted. In the Anthropic Python SDK, he lists the session's files, selects the report by name, downloads it by ID and writes the bytes locally:

```python
from pathlib import Path

outputs = client.beta.files.list(scope_id=session.id, betas=["managed-agents-2026-04-01"])
report = next((f for f in outputs.data if f.filename == "report.html"), None)
content = client.beta.files.download(report.id)
Path("report.html").write_bytes(content.read())
```

Selecting by name matters because the mounted input CSV appears in the same list. `report` is `None` when nothing matches, so check it before downloading.